Logs, minimal reproduction steps, the SDK wrapper version and the platform version are what to request from a developer who brings a Zoom Video SDK problem on Flutter or React Native. Such problems commonly involve audio routing and device disconnects, background/foreground behavior, native builds, or permissions for the camera and mic. The partner-built Zoom plugin for Claude records this guidance in its video-sdk reference "Forum-Derived Top Questions (Video SDK)".